**The wizard accepted my export and reached the Review step, then said "That doesn't look like a claude.ai export" when I clicked Import. How can it be fine one moment and wrong the next?**

Check your version. Claude Desktop on third-party (3P) before 4.23118.0 can show that message after **Import** on the **Review** step, and the export can still be valid. Have the app download the current Claude CLI binary, the helper program that runs imports: close the wizard, send any message in a new conversation or task, and wait for Claude's reply. Then import the export again. If you obtained the export by signing in to claude.ai, fetch it again beforehand, since closing the wizard deletes the fetched copy.